**How to write an `Example` row for a hillclimb `state.json`**

In the hillclimb state schema (v2), the `examples` array holds every row of the eval set, and the report renderer reads it to build `report.html`. These steps produce one valid row.

1. Supply the three required fields. `id` and `prompt` are strings. `results` maps each variant id to an array of `RepResult` objects, one per repetition, and a variant's array is allowed to be empty.
2. Assign a `split` if you divide your data. The accepted values are `"train"`, `"val"` and `"test"`.
3. Put `tags` in a deliberate order. The UI clusters rows by `tags[0]`, and any later entries act as secondary filters. This array took over from the single `category` field of schema v1.
4. Store any extra sidecar data in `meta`, which accepts arbitrary keys.
5. List input artifacts in `attachments`. They appear above the first user turn in the transcript view.

```json
{
  "id": "case-012",
  "prompt": "Summarize the chart.",
  "split": "val",
  "tags": ["charts", "short"],
  "meta": { "author": "eval-team" },
  "attachments": [{ "ref": "inputs/chart.png", "alt": "Sales chart" }],
  "results": {
    "baseline": [{ "scores": { "correct": 1 } }],
    "v1": []
  }
}
```

Here the row groups under `charts`, and `v1` has no reps yet. The attachment has no `kind`, so it is inferred from `ref`. An `Attachment` has the shape `{ kind?, ref, alt? }`, and `kind` may be `"image"`, `"svg"`, `"html"`, `"pdf"`, `"json"`, `"text"`, `"code"`, `"file"` or `"url"`.